# Forum question: can I skip writing the agent loop?

**Question.** I'm a solo developer and I want an agent that tidies up CSV exports every night. I don't want to write or host the loop that calls the model and runs its tools. What does Claude Platform offer? I also found a web page describing almost exactly this agent, and I'd like to start from it.

**Answer.** Look at Claude Managed Agents. It is a hosted product: Anthropic operates the agent loop, and your part is defining the agent. Each run is called a session, and Anthropic provisions a sandboxed container for every session, which is where the agent's tools execute. If you later want the tools to execute on a worker of your own, that is the second option, and you get it by using a `self_hosted` environment. For what you describe, the container that Anthropic provisions leaves you with neither a loop nor a worker to operate.

To get going, use the onboarding subcommand of the `claude-api` skill. Typed on its own, it opens an interview:

```
/claude-api managed-agents-onboard
```

The interview carries you from an idea to a session you can run, and it makes three moves: first the agent, then the environment the agent runs in, then a live test session.

Since you already have a page that describes the agent, you can put its URL after the subcommand:

```
/claude-api managed-agents-onboard https://...
```

In that form the named page replaces the interview, so you onboard from the page and not from your answers. Pick the bare command if you would rather explain the nightly job in your own words, and the URL form if the page says it well enough.